Kwame, a freelance Python developer, is wiring a support-ticket search for a client. His code calls an embedding search and a keyword search in several places, and he wants one object to handle both.

The multi-index RAG pipeline from the Claude Academy course on Claude with Google Cloud's Vertex AI uses this Python `Retriever` pattern:

```python
class Retriever:
    def __init__(self, *indexes):
        self._indexes = list(indexes)

    def add_document(self, document):
        for index in self._indexes:
            index.add_document(document)

    def search(self, query_text, k=1, k_rrf=60):
        all_results = [index.search(query_text, k) for index in self._indexes]
        # Apply reciprocal rank fusion
        # ... merge logic here ...
```

The constructor stores any number of indexes in a list. `add_document` passes a document to every index. `search` gathers results from each index and then applies reciprocal rank fusion, a merge based on rank positions. The merge logic is left out of this skeleton, so Kwame still fills it in.